To give everyone in an organization the same CLAUDE.md instructions in Claude Code, an administrator sets `claudeMd`, a key that is read from managed settings alone. To keep particular CLAUDE.md files from being picked up as memory loads, the key is `claudeMdExcludes`. That second key is open to any settings file, including `~/.claude/settings.json`, `.claude/settings.json` and `.claude/settings.local.json`, so a single developer can use it without an administrator.